**Requiring auth on every path would break OAuth client registration. What then?**

My MCP server sits behind a Claude Enterprise tunnel. It serves OAuth endpoints and a health check on the same port as the tools.

**Answer:** A tunnel route exposes every path on its internal host and port, so the default is authentication on each path. For endpoints that have to work without it, placement depends on kind.

OAuth metadata, token and registration endpoints are the exception: they can stay open on the routed port, so registration keeps working. Your health check doesn't qualify. It belongs on a port with no route, as does any other unauthenticated endpoint, such as metrics or an MCP server that has no sign-in.